A math tutoring site shows students a short "how I worked it out" panel from Claude and estimates cost by measuring the text in that panel. The reported output tokens are higher than the estimate.

The site sets thinking `display` to `"summarized"`. With that value, the `thinking` field in a Claude API response contains a summary that keeps the key ideas, and the raw thinking is not shown. A different model writes this summary, and the model that did the thinking never receives it. Output tokens count the full thinking, so the length of the panel text does not measure them.

The summary suits the student panel well. For cost tracking, the site should read billed tokens from the response's `usage` and stop counting characters in the `thinking` field.